**Q: How do my tokens turn into the CCU number on Claude Platform on AWS or Claude in Microsoft Foundry? I want to reconcile it myself.**

Anthropic follows four steps on both platforms. First it rates your token usage in USD at the standard per-model, per-feature rates, the same ones listed in Claude's model pricing. Next it applies any negotiated discount. The result is converted to Claude Consumption Units (CCUs) at $0.01 USD per CCU, and the quantity is reported to AWS Marketplace or the Azure Marketplace.

As a worked example, Claude Sonnet 4.6 costs $3 per million base input tokens and $15 per million output tokens. One million of each at standard pricing with no discount comes to $18, which converts to 1,800 CCU.